**Unsigned SAML assertions and mismatched signing certificates**

Once a tenant administrator saves the SAML section in Claude for Government, the identity provider must sign its assertions. Sign-in fails when the assertion is unsigned, when the signing certificate has expired, or when the certificate differs from the one in the saved metadata. Each of these shows "Invalid signature in response from identity provider". A missing signature is fixed entirely in the provider, by turning on assertion signing. A certificate problem is fixed by renewing the certificate if it has lapsed and then pasting the provider's new metadata under **Connect with SAML**.